**Q: We build MCP clients in production and would love to lock onto a tool's output type and get told when it changes incompatibly. Is something like that on the table?**

It is within the scope of the "tool result stability" work in the Model Context Protocol's Core Primitives Working Group. The work covers three questions:

- what stability means for a result type;
- an identity for that type which clients can compare and pin;
- how schema changes are classified as compatible or breaking, and how they are signalled.

The motivation is that MCP clients have no stability guarantee for tool result types. Treat this as work in progress: the group's initial charter (2026-11-11) gave the item's status as "Problem statement seeking feedback," with David Soria Parra as champion.